**Reading a secret back from a Claude Tag Bundle credential**

*I lost the token I stored in a Bundle credential last month. I figured a GET on the credential would hand it back. Right?*

It won't. Responses from the Claude Tag API (beta, Claude Enterprise only) mirror the fields you send when adding a credential, including `display_name`, `allowed_hosts`, `path_prefixes` and `auth`, but the returned `auth` object omits every secret field.

What's missing depends on the type. A `bearer` credential comes back without each header's `value`. A `basic` credential omits both `username` and `password`, because the username counts as secret too. For `gcp_service_account_key`, the `key` is left out. Non-secret settings, such as a header's `name` or a Google `scope`, remain in the response.